**Can Claude add people and departments to Phished?**

Yes. The Phished connector for Claude, listed in the Claude Marketplace, includes five tools for creating people and organizational structure in a Phished tenant. Two of them add people: create-administrator makes an administrator and create-recipient makes a recipient. The other three build structure: create-department for a department, create-location for a location and create-target-list for a target list. These tools come through the Phished MCP server, which connects Claude directly to the user's Phished tenant and lets the user control it.